Rosa set up her home speakers years ago and has forgotten much of it. She can't recall which streaming accounts are linked, what she saved, or whether shuffle is the reason her songs arrive out of order. She would like to check before playing anything.

The Sonos plugin for Claude lists lookup tools alongside its playback ones. For music sources and saved items there are `get_registered_music_services`, `get_sonos_favorites` and `get_sonos_playlists`. For settings there are `get_shuffle_repeat_crossfade` and `get_night_sound_and_speech_enhancement`. Judging by the names, Rosa's three questions line up with `get_registered_music_services` for the linked accounts, `get_sonos_favorites` and `get_sonos_playlists` for what she saved, and `get_shuffle_repeat_crossfade` for the song order. She can ask about each from her conversation with Claude.